`client.beta.user_profiles.create_enrollment_url()` is the Python SDK method that creates a Verification Portal enrollment link for a user profile on Claude Platform on AWS. It corresponds to `POST /v1/user_profiles/{id}/enrollment_url` and lives in the beta namespace, as do its counterparts in the other SDKs and the CLI:

```
Python:     client.beta.user_profiles.create_enrollment_url()
TypeScript: client.beta.userProfiles.createEnrollmentURL()
Go:         client.Beta.UserProfiles.NewEnrollmentURL()
CLI:        ant beta:user-profiles create-enrollment-url
```